**Our chatbot already uses much of our Messages API token allowance. If we add Managed Agents, do the two compete?**

Yes, for tokens. Model inference inside a Claude Managed Agents (beta) session draws from your organization's standard ITPM and OTPM limits (input and output tokens per minute), so busy sessions and your chatbot use the same allowance.

The confusion usually comes from the fact that Managed Agents endpoints have their own per-organization requests-per-minute (RPM) limits, separate from the Messages API token limits. Those govern calls to the endpoints, for instance 300 create operations a minute on Agents, Sessions and Vaults. They don't exempt the model's work in a session from token limits, so plan for both.